A weather-modeling team moves its agent from its own servers to hosted infrastructure. Shell commands from separate scripts used to be open side by side, and now they seem to queue.

The environment explains it. With async tools in Claude Managed Agents (beta, header `managed-agents-2026-04-01`), the agent makes tool calls from scripts. In a self-hosted sandbox, several `bash` calls can be open at the same time, and the worker determines which shell runs each one.

In a cloud environment, all of a thread's scripts share the thread's shell. The server can delay a `bash` call until the running one ends, even when a different script made it. One exception affects ordering: a call waiting for your confirmation doesn't hold the shell, so later calls can run before it. Commands that depend on a confirmed step shouldn't be issued until that step returns.